`sandbox.autoAllowBashIfSandboxed` is a Claude Code setting to watch when requiring a sandbox on an SSH host used by Claude Desktop sessions. Where a sandbox starts that didn't run before, a `true` for this key in a user's, a project's or a local settings file on the host takes effect. Outside Auto mode, sandboxed Bash commands then run without a prompt, even past an ask rule for all of Bash.